**`mcp-publisher login dns` with several published keys**

`mcp-publisher login dns` works when a domain publishes more than one MCP key, because the official MCP Registry (in preview) tries every valid one. A different key in some other TXT record gets no precedence over the correct key. The requirement is that one or more records contain the public key belonging to the private key used for the login. Retired MCP authentication records should be deleted once they are unneeded, leaving keys still in use and other services' TXT records in place.